**I wrote extension attributes on a few users and the Claude Office add-in ignores them, with no error anywhere. A colleague thinks it's because our manifest doesn't turn on Entra sign-in. Could that really be it?**

Yes, your colleague's explanation fits. Per-user extension attributes require `entra_sso=1` in the add-in's manifest. The add-in gets these values from claims in the user's Entra ID token, and without that setting it never acquires an Entra token at all. The attributes are then never read, and they silently do nothing, so you get no error message pointing at the cause. Check the manifest for `entra_sso=1`. In the `claude-for-msft-365-install` plugin, `/claude-for-msft-365-install:manifest` is the command that generates the customized manifest XML.